**Q: How long does the MCP Tunnels cert last, and do I have to restart the gateway after renewing?**

The server certificate in MCP Tunnels (private beta) is valid for 90 days, and you need to renew it before it expires. In a Docker Compose deployment, the `setup` service does the renewal:

```shell
docker compose run --rm setup renew-cert --output=dir:/data
```

A restart isn't needed. The MCP Gateway, the Anthropic-provided component that terminates the inner TLS layer, polls the certificate file every 30 seconds and reloads it automatically when the file changes. An expired certificate is one of the things to check when the TLS handshake fails.